**In the Zoom Video SDK for Linux, I assume any participant can delete a chat message with the chat object. Right?**

No. According to the Zoom plugin's singleton-hierarchy guide in anthropics/knowledge-work-plugins, `deleteChatMessage(messageID)` is host only. It belongs to the Chat Helper, `IZoomVideoSDKChatHelper`, which also sends messages and checks privileges:

```cpp
IZoomVideoSDKChatHelper* chat = video_sdk_obj->getChatHelper();

chat->sendChatToAll("Hello everyone!");
chat->sendChatToUser(user, "Private message");

chat->deleteChatMessage(messageID);  // host only

ZoomVideoSDKChatPrivilegeType priv = chat->getChatPrivilege();
```

`sendChatToAll()` reaches everyone, and `sendChatToUser()` takes a user plus the text for a private message. `getChatPrivilege()` returns a `ZoomVideoSDKChatPrivilegeType`. Incoming chat arrives through a callback: implement `onChatNewMessageNotify()` in your delegate, the object that holds your SDK event callbacks.